The spend report in org analytics, on Claude for Teams and Enterprise plans, shows estimated spend per user and per model. It is updated daily and can be exported as CSV. On Team plans and on seat-based Enterprise plans, which have Standard and Premium seats, two conditions apply: the report covers usage-credit spend, and it appears once an Owner turns on usage credits. Usage credits let people keep working past their plan's usage limit.